Nadia maintains a monorepo and has one set of frontend conventions that concerns three folders. She had been keeping near-duplicate Claude Code rule files, one per folder, and they kept drifting apart.

One file with several patterns is enough. Rules and skills in Claude Code can have frontmatter, a YAML block at the top of the file, that includes a `paths:` field. Claude Code 2.1.84 (March 26, 2026) made `paths:` accept a YAML list of globs, which are wildcard file patterns. Nadia merges her copies into a single rule with one glob per line:

```yaml
---
paths:
  - "apps/web/**/*.tsx"
  - "apps/admin/**/*.tsx"
  - "packages/ui/**/*.tsx"
---
```

The list form works in the frontmatter of skills as well as rules. Teammates need version 2.1.84 or later, the release that introduced it.